The GoDaddy plugin for Claude lists three cart tools, `create_cart`, `get_cart` and `update_cart`, and two mailbox tools, `check_mailbox_eligibility` and `create_mailbox`. According to the plugin's marketplace listing, a user builds a cart and pays on GoDaddy.com, while setting up new mailboxes is something offered to people who are already GoDaddy customers.